A GitHub Actions identity token, once decoded, is a set of claims describing the workflow run. For a push to `main` it looks like this:

```json
{
  "iss": "https://token.actions.githubusercontent.com",
  "sub": "repo:your-org/your-repo:ref:refs/heads/main",
  "aud": "https://api.anthropic.com",
  "repository": "your-org/your-repo",
  "repository_owner": "your-org",
  "ref": "refs/heads/main",
  "sha": "abc123...",
  "workflow": "CI",
  "actor": "octocat",
  "event_name": "push"
}
```

Under Workload Identity Federation, which exchanges this token for Claude API access, an Anthropic federation rule matches against these claims to determine whether the run can authenticate.